A validation pass is a test run that checks what one cost lever does to a Claude API workload, and the baseline is the run it is compared against. Both exercise the model, so both are billed as real API spend. An optimization effort thus has a cost of its own that grows with each lever tested. A lever whose possible saving would not repay the runs and effort needed to validate it does not earn an eval cycle.